**Which types do I annotate messages and tool results with in a typed Python Claude tool loop?**

Import them from `anthropic.types` in the Python SDK. The Claude Cookbook's manual zoom-tool loop, written with plain `client.messages.create` calls, uses five:

```python
from anthropic.types import (
    ContentBlockParam,
    ImageBlockParam,
    MessageParam,
    TextBlockParam,
    ToolResultBlockParam,
)
```

The blocks of the opening user message are a `list[ContentBlockParam]`, and the conversation is a `list[MessageParam]`. The results returned for a turn's tool calls are a `list[ToolResultBlockParam]`. The output of one zoom call, which crops and magnifies an image region or reports an error as text, is a `list[TextBlockParam | ImageBlockParam]`. A tool call's `block.input` is typed loosely, so the loop converts it with `dict(cast(Mapping[str, Any], block.input))`.